**One account fails in a company-wide reset**

After a phishing wave, a developer at a furniture manufacturer loops over every member of the company's Claude Enterprise organization and signs each one out. All calls succeed except the one for the founder, which returns 400.

The founder is the organization's primary owner. The beta Admin API request `POST /v1/organizations/users/{user_id}/sign_out` can't sign out the member who holds that role, and it returns 400 with the error code `cannot_sign_out_primary_owner`. The web interface offers no way around it: nobody in the organization can sign out the primary owner on the Members page either.

The primary owner signs out their own sessions from their account settings in claude.ai. The developer's loop can skip the member whose role is `primary_owner`, or catch that error code, and then send the founder a message asking her to do this step herself.